# The container behind programmatic tool calling

Programmatic tool calling on the Claude API lets Claude write Python that calls your tools as functions. It requires the code execution tool at version `code_execution_20260120` or later and a supported model such as `claude-opus-5-6`. The Python runs in a sandboxed container, the same kind that the code execution tool uses.

**Birth and reuse.** A request starts a fresh container unless it names an existing one. Responses report the container in the `container` field, which holds an `id` and an `expires_at` timestamp. Sending the ID on the next request carries state forward. Reuse stops being a choice when Claude's code is paused on one of your tools: a request that omits the ID at that point is rejected.

**Idle periods.** Roughly 5 minutes without activity causes the container to be checkpointed. A later request with its ID restores it, as long as that request arrives within 30 days of creation. Expiry is counted from creation, and after 30 days the container has expired.

**Waiting on a tool.** A pending call has a much shorter allowance. After about 4 minutes it times out, and Claude's code sees a `TimeoutError`. The count begins when the code makes the call, which is earlier than the moment the paused response reaches your client, so the usable time is under 4 minutes.

**What `expires_at` reports.** The timestamp matches neither limit. It is a shorter rolling value that says nothing about the 30-day lifetime. On a paused response it lands later than the call's timeout, so a client that schedules its tool work against `expires_at` can answer too late.